**Argo CD and the Helm steps for a wrong MCP tunnel value**

Argo CD installs of a Claude Enterprise MCP tunnel follow the Helm steps for a corrected domain or ID, with one change at the point where setup runs. With a setup-issued server certificate, remove the stored domain and immediately start a full sync, leaving `setup.force` out. You don't prepare or run the `helm upgrade` with `--set setup.force=true`. Earlier in the correction, automated sync is turned off and `setup.skip` is recorded and set to `false`.